The FXMacroData plugin for Claude provides six slash commands, which are commands whose names begin with a forward slash. They are `/connection-check`, `/currency-context`, `/macro-brief`, `/macro-research`, `/pair-brief` and `/release-context`. The plugin's Claude marketplace listing shows them under what is included, together with the Fxmacrodata connector and the fxmacrodata, macro-evidence and research-provenance skills.